# Status and code together: reading an External Storage activation failure

An HTTP status alone doesn't explain why an External Storage request failed. External Storage is the Admin API's name for customer-owned storage in Enterprise Frontier Safeguards (beta), and activation is the request in which Anthropic checks a registered Amazon S3 or Google Cloud Storage bucket. A failure is identified by the status and by whether `error.details.error_code` is present.

**400 with `storage_verification_failed`.** A bucket check failed, and `error.details.failed_checks` describes the problems. On S3, each entry has `check`, `role` and `message`. Fix them all and activate again, noting that `already_registered` has a separate fix. On Google Cloud Storage, do what each `message` says and resend, waiting 10 minutes if you applied the setup again. Should a `message` tell you to create new External Storage, activate the new one instead.

**400 with no code.** Anthropic refused an identifying detail: the AWS account ID, bucket name or region on S3, or the region, project number or bucket name on Google Cloud Storage. The `message` gives the remedy.

**400 with `grant_required`.** The problem is Anthropic's approval, which is given to a whole organization or to chosen workspaces. At register or activate, no workspace is involved, so the message is about the organization. At attach, it means that the workspace isn't covered. Nothing changes.

**503 with no code.** Anthropic couldn't run its bucket check. This happens at activate and, for S3, at attach too. Try again in a few minutes, and tell your Anthropic account team if it persists.

**503 with `authorization_check_unavailable`.** Anthropic's approval couldn't be checked at that moment, at register, activate or attach. Wait the number of seconds in the `Retry-After` header and send the same request.